Traffic to a ski resort's trail conditions bot comes in bursts at opening time and thins out by afternoon. Every request repeats the same long description of lifts and runs, and the Java developer wants that text reused and wants a say in how long it is kept.

Prompt caching on the Claude API covers this. The Java SDK type that carries cache control is `CacheControlEphemeral`, in `com.anthropic.models.messages`. Its builder has a `.ttl(...)` setting (time to live) with two values: `CacheControlEphemeral.Ttl.TTL_5M` for five minutes and `CacheControlEphemeral.Ttl.TTL_1H` for one hour.

```java
import com.anthropic.models.messages.CacheControlEphemeral;
import com.anthropic.models.messages.TextBlockParam;

TextBlockParam resortGuide = TextBlockParam.builder()
    .text(longSystemPrompt)
    .cacheControl(CacheControlEphemeral.builder()
        .ttl(CacheControlEphemeral.Ttl.TTL_1H)
        .build())
    .build();
```

Setting `.ttl(...)` is optional. The finished block goes into `.systemOfTextBlockParams(List.of(resortGuide))`, since `.system(String)` cannot carry cache control.